Picking a model for an agent that runs on Anthropic's managed harness means choosing among these identifiers. The 5-series options are `claude-fable-5-2`, `claude-mythos-5-2`, `claude-fable-5-1`, `claude-mythos-5-1`, `claude-fable-5`, `claude-mythos-5`, `claude-opus-5-6`, `claude-opus-5-5`, `claude-opus-5`, `claude-sonnet-5-6`, `claude-sonnet-5-5`, `claude-sonnet-5` and `claude-haiku-5-5`. The 4-series options are `claude-haiku-4-5-20251001`, `claude-opus-4-8`, `claude-opus-4-7`, `claude-opus-4-6`, `claude-sonnet-4-6` and `claude-opus-4-5-20251101`. One more, `claude-mythos-preview`, completes the set. Together they make up the supported models of Claude Managed Agents, which is in beta.